To get a prototype running, a freelance developer pasted a weather service key directly into a helper script and copied a client's real records in as sample data. She is about to upload the whole folder so that Claude can use it.

The folder is a custom skill, a package of instructions, scripts and supporting files for Claude. Two security rules apply to it: never hardcode credentials such as API keys in a skill, and do not include sensitive data in skill files. Both the key and the records have to come out before the upload.

The Claude Cookbook's Python notebook on custom skills treats its own Anthropic key the same way, loading it from the environment outside any skill folder:

```python
load_dotenv(Path.cwd().parent / ".env")
API_KEY = os.getenv("ANTHROPIC_API_KEY")
client = Anthropic(api_key=API_KEY)
```